**Six ClickHouse tasks and the plugin that covers them**

Working on tabular data through a pandas-style API is the job of `chdb-datastore`, and running SQL on files or remote databases falls to `chdb-sql`. Architecture design belongs to `clickhouse-architecture-advisor`, while schema, query and configuration reviews go to `clickhouse-best-practices`. Node.js client code is handled by `clickhouse-js-node-coding`, and RowBinary stream code by `clickhouse-js-node-rowbinary`. These six skills appear together as the included contents of one plugin in Claude's marketplace, ClickHouse Best Practices.